A data analyst, Mireille, asks Claude in her team's Slack channel to pull figures from a supplier's website. The request never gets through, although the site loads fine in her own browser. She retries twice and suspects an outage.

One explanation to check is how Claude Tag, the second generation of the Claude app in Slack, treats outbound traffic: a request that nothing allows is blocked. Three things can allow one. The first is a rule, the match conditions that Agent Proxy (the network layer that injects credentials) checks against each outbound request. The second is a domain entry. The third is the network access setting of the environment, the sandboxed compute configuration the session runs in. When none of the three covers the supplier's site, retrying changes nothing. Mireille can ask an Owner or a Claude Tag admin to review the allowed domains in her channel's bundle.